Who picks the size of the reasoning allowance? In one legacy mode of the Claude Messages API, the developer does, request by request, by sending a token count in `budget_tokens`. A supporting model such as Claude Opus 4.5 thinks against that count first and only then starts writing its answer. This arrangement is needed only when a model lacks adaptive thinking, which makes it a deprecated special case for earlier models. Its name is extended thinking.